**Q: I enabled a plugin myself in Claude Code, and my company has `allowManagedHooksOnly` on. Does enabling the plugin mean its hooks count as trusted?**

No. `allowManagedHooksOnly` restricts which hooks run in Claude Code, and it doesn't trust hooks from plugins that users enable themselves. Turning the plugin on from your own settings doesn't earn its hooks an exemption.

The key is a managed setting, meaning it comes from your organization's policy, delivered as server-managed settings, an MDM policy, or a `managed-settings.json` file. If you need that plugin's hooks, talk to the administrator who maintains the policy. Which marketplaces plugins may come from is a separate question, decided by `strictKnownMarketplaces` and `blockedMarketplaces`.